# Time markers in the Optimization Function Selection skill

Anthropic's bio-research plugin contains a skill named Optimization Function Selection, which helps researchers choose the two-axis framework (the optimization function) for evaluating a project's impact. Its guidance refers to several points in time.

**At the first exchange.** The skill directs Claude to begin Phase 1 with three questions for the user. The first asks for the primary goal, answered as A, B, C or D. The second asks what success would look like in 3-5 years, and the third asks who cares if the project succeeds.

**Once the answers are given.** Claude and the user work together to select the right optimization function and to position the work for maximum impact. Three of the skill's warning signs concern this choice and its scoring: an inability to articulate which framework applies, a project type that does not match its evaluation framework, and a LOW score on both axes.

**Before the 2-year mark.** Under the principle "Articulate Early," the skill tells scientists to discuss their framework with mentors before they are 2 years in. Never explicitly discussing impact assessment is another item on its list of warning signs. The reason the skill gives for stating the framework openly is that explicit framing prevents years of misalignment.

**At 3-5 years.** This is the horizon of the second Phase 1 question, for which the user describes the ideal outcome in 1-2 sentences.